**Older project sessions and November 13, 2026**

Sessions in Claude's new projects experience that began before November 13, 2026 may be absent from `GET /v1/compliance/apps/sessions/remote`, and filtering by project doesn't rule that out. An unfiltered call to this Claude Enterprise Compliance API endpoint loses more. It drops runs of a project's Claude Code scheduled tasks that have their own session, along with sessions predating your organization's Compliance API coverage of these projects. To list that last group, pass the `project_ids[]` filter.